**`"auto_install"` for plugins in `org-plugins/`**

`"auto_install"` is one of the values of `installationPreference`, a field in the `.claude-plugin/plugin.json` manifest of a plugin that an administrator places in the system-wide `org-plugins/` directory of Claude Desktop on 3P. It installs the plugin automatically, so users don't have to add it. It also respects removal: once a user uninstalls the plugin, it stays uninstalled for that user and isn't put back.

```json
"installationPreference": "auto_install"
```